In the Claude Console, **Policy for new workspaces** sits in the organization view of the Data retention page. Open https://platform.claude.com/data-controls/retention, select **Organization** at the top, and find the policy there. The same location serves for setting it the first time and for changing it later. The policy belongs to Enterprise Frontier Safeguards, a Claude Platform beta, and selects the settings for workspaces created afterward.